SEO reporting, diagnosing a drop in clicks, finding click-through rate (CTR) opportunities, inspecting URLs, and looking at indexing and sitemaps are the six areas covered by one plugin in the Claude marketplace on claude.com. It bundles 12 read-only skills for Search Console, Google's tool, and the marketplace lists it under the name "Google Search Console – Automations.app".